**We save chat history to a database and normalize every string field on the way in (trim, lowercase IDs, that kind of thing). Is there anything in Claude's thinking blocks we shouldn't touch? We're on the PHP SDK.**

Exclude the signature from that cleanup. Each `ThinkingBlock` returned by the Anthropic PHP SDK has a `$block->signature` property, an opaque string that isn't meant to be read or interpreted. If you pass thinking blocks back to Claude in a multi-turn conversation, the signature must be preserved verbatim, so store and replay exactly what you received.

```php
use Anthropic\Messages\ThinkingBlock;

foreach ($message->content as $block) {
    if ($block instanceof ThinkingBlock) {
        $signature = $block->signature; // keep unchanged
    }
}
```

Trimming, changing case or truncating would break the verbatim requirement.